The Core Primitives Working Group is a working group of the Model Context Protocol (MCP) community. Its mission is to coordinate proposals that improve MCP's core primitives. On the MCP roadmap, the group is named under the priority area called Improved Primitives. The roadmap assigns it some specific work, such as primitive annotations, and leaves the rest of that priority area open for the group to define.